**Stopping a Message Batch before processing ends**

A Message Batch in the Claude API's beta Message Batches API can be stopped as long as its processing has not yet ended. Cancellation passes through an intermediate step: the batch first moves into the `canceling` state, and requests that are already in progress and cannot be interrupted may still be completed by the system before cancellation is finalized. The operation that starts this is "Cancel a Message Batch":

```
POST /v1/messages/batches/{message_batch_id}/cancel
```